**`concepts/` in the `zoom-oauth` skill**

The `concepts/` folder of the `zoom-oauth` skill, part of the partner-built Zoom plugin in Anthropic's knowledge-work-plugins repository, holds five files on core OAuth ideas. `oauth-flows.md` covers four flows: Server-to-Server (S2S), User, Device and Chatbot. `token-lifecycle.md` deals with expiration, refresh and revocation. `pkce.md` explains PKCE (Proof Key for Code Exchange) security for public clients, meaning apps that cannot keep secrets. `scopes-architecture.md` compares Classic and Granular scopes, and `state-parameter.md` describes CSRF protection with the `state` parameter.